# Questions about what the Compliance API Activity Feed cannot tell you

**Can I count `claude_chat_viewed` entries to measure reading?**
No. Any `claude_*_viewed` activity marks a Claude app fetching content from Anthropic's servers, and each repeat fetch is logged again. Web, desktop and mobile apps load at different moments, sometimes in the background, and may display cached copies. Totals differ by platform and match neither messages sent nor screens viewed.

**Can I list surviving projects by subtracting deletions from creations?**
That list would include projects that no longer exist. When the organization's retention policy deletes a project, chat or published artifact, the corresponding `claude_project_deleted`, `claude_chat_deleted` or `claude_published_artifact_deleted` entry is never written. An admin's edit to the policy does show, as a `data_retention_periods` update within `claude_organization_settings_updated`.

**Can I rebuild current settings by replaying setting updates?**
Replay misses any default that Anthropic changed, because the feed logs only changes that someone saved. Ask the Get effective organization settings endpoint for the present value.

**Why is `filename` blank?**
Activities about files, project documents and artifacts exclude names and titles. As of September 24, 2026, `filename` and `title` are always omitted, empty or `null`, and this applies to older activities too.

**How do I get the name, then?**
Take the `claude_file_*`, `claude_proj_doc_*` or `claude_artifact_version_*` ID from the activity and send it to the Compliance API metadata endpoint for that kind of object. The call requires a Compliance Access Key with `read:compliance_user_data`. It works only while the item still exists and only when the activity includes one of those IDs.